**My login to our business tools is limited. If I connect them through the plugin, can Claude pull up the parts I'm locked out of?**

It can't. With the Claude for Small Business plugin, your existing permissions in every connected tool stay in force. Claude reads what your account in that tool can read and has no view of data you don't already have access to. That holds across the plugin's skills, whether `/monday-brief` is reading your CRM or `/close-month` is reading your accounting and payment records.